**The sandbox VM bundle (Claude Desktop on 3P)**

The sandbox VM bundle is required for running advanced file analysis, the feature that lets Claude run code against attached files in a Chat conversation in Claude Desktop on third-party (3P). The app downloads the bundle from Anthropic. The one exception is a deployment where the administrator used the offline installer.